**The Claude Platform on AWS URL for creating a Managed Agents session has no workspace in it. How do I say which workspace I mean?**

Put the workspace ID in a request header. Anthropic's example for the beta Create Session call on Claude Platform on AWS, a POST to `https://aws-external-anthropic.$AWS_REGION.api.aws/v1/sessions`, includes this line:

```bash
-H "anthropic-workspace-id: $ANTHROPIC_AWS_WORKSPACE_ID"
```

The header name is `anthropic-workspace-id`, and the value comes from the environment variable `ANTHROPIC_AWS_WORKSPACE_ID`. It travels next to the SigV4 signing options and the `x-amz-security-token` header, and the workspace does not appear in the example's JSON body. Google Cloud (Anthropic managed) handles this differently, because its example places the workspace ID in the URL path.